**Check marks and warning signs in the clinical-note-extract review table: what does each mean?**

Four symbols in the status column describe non-null results in this skill from Anthropic's anthropics/healthcare repository:

- `✓` means the field is populated.
- `✓ validated` means a code was confirmed via MCP.
- `⚠ range` marks a numeric value that is out of bounds.
- `⚠ unvalidated` marks a code-typed field for which MCP was unavailable or found no match.

A plain `✓` therefore says only that a value is there, while `✓ validated` adds a confirmed code lookup. In the skill's sample table, `primary_dx_icd10` holds J44.1 with status `✓ validated`. Note that `⚠ unvalidated` covers two different situations, so it does not by itself tell you whether the lookup ran.